**Where the next and previous page cursors come from in the Claude API's member list**

Fetching the next page of organization members needs an ID for `after_id`, and fetching the previous page needs one for `before_id`. The current response supplies both. The ID that ends the `data` list is given as `last_id` and pairs with `after_id`; the ID that begins it is given as `first_id` and pairs with `before_id`. Both values may be null. They belong to the response of List Users, `GET /v1/organizations/users`. In this example, `FIRST_ID` is a shell variable set to a returned `first_id`:

```bash
curl "https://api.anthropic.com/v1/organizations/users?before_id=$FIRST_ID" \
    -H 'anthropic-version: 2026-10-21' \
    -H "Authorization: Bearer $ANTHROPIC_API_KEY"
```